EFS, short for Enterprise Frontier Safeguards, is a beta feature that organizations can use with Claude on Google Cloud's Agent Platform. On this platform, EFS relies on Cloud Storage buckets located in the customer's own Google Cloud project. Those buckets hold copies of the prompts and responses that EFS covers, and the copies are encrypted. Coverage extends only to the endpoints and models listed in the setup guide from the Anthropic account team, and batch prediction is excluded. EFS must not be used for traffic that includes protected health information.